Even a correct session ID can yield no transcript from the Compliance API for Claude Enterprise. Before blaming the ID, consider whether the remote (cloud) session is in the `pending` state, whether it was deleted, and whether your Compliance Access Key can read the organization that the session is in. The remote session messages endpoint answers each of these situations with the status it also uses for sessions that do not exist: 404 Not Found.